**What happens at the end of the review for a change to a live Linked billing app?**

For Linked billing (Claude Platform OAuth, beta), there are two outcomes. With approval, the app is live again: any eligible customer can link, the **Test users** list disappears from the Claude Console, and the testing rules for spend caps end. Those rules include the required monthly cap of $50 USD or less for anyone who links.

With a rejection, the app's status becomes **Not approved** and the review-period restrictions continue. New connections remain limited to test users, and the testing cap rules remain in force. Getting another review at that point takes a request to Anthropic support.